**I assume the social-content-engine skill won't add fake scarcity like "almost gone" to drive clicks. Correct?**

Correct. Among its price and claim rules, the social-content-engine skill in Anthropic's small-business plugin tells Claude never to write "limited stock" or "almost gone" unless the Shopify inventory number supports the phrase. That number comes from the `variants[].inventory_quantity` field, which the skill also uses to decide whether a product gets featured. The phrases are not banned outright; they are allowed when the stock count actually justifies them, and not otherwise.